Setting two environment variables is all it takes to send command-line traffic to Claude Platform on AWS. With `AWS_REGION` and `ANTHROPIC_AWS_WORKSPACE_ID` in place, commands of the `ant` CLI go to that service, apart from `ant beta:worker`. Unlike the SDK languages, the CLI has nothing to construct. Forgetting the workspace ID raises no error, so the absence of a failure proves little; verify the configuration with `ant auth status`.